**`//t:Rebuild` and MSBuild syntax by shell**

`//t:Rebuild` is the MSBuild switch for a clean rebuild from git bash, as listed in the Zoom plugin's Windows build-errors guide in Anthropic's knowledge-work-plugins repository. In git bash the path to the `.vcxproj` project file may use forward slashes or backslashes. From cmd.exe or PowerShell, the guide uses normal Windows paths and switches with a single slash, as in this Zoom Windows SDK sample build:

```cmd
"C:\Program Files (x86)\Microsoft Visual Studio\2022\BuildTools\MSBuild\Current\Bin\MSBuild.exe" ^
  ZoomSDKSample.vcxproj /p:Configuration=Release /p:Platform=x64
```